Safety Cases are the flagged cases that automated safety monitoring turns up. Anthropic runs that monitoring, including for organizations on Enterprise Frontier Safeguards (EFS), its beta Zero Data Retention offering for Claude's most capable models. The human step is where EFS differs: the customer's own people review each Safety Case and Anthropic's reviewers do not, since Anthropic Human Review stays off at all times.